During code review of a PHP script that builds Claude API message batches, check the array key that names each request. If the key ends in a capital I and a lowercase d, the Claude PHP SDK passes it along unchanged and the request ends up with no `custom_id` at all. The faulty spelling is `customId`. Either `customID` or `custom_id` fixes it.

```php
// wrong
$requests[] = ['customId' => 'ticket-7', 'params' => [...]];
// right
$requests[] = ['customID' => 'ticket-7', 'params' => [...]];

$batch = $client->messages->batches->create(requests: $requests);
```